**I'm learning prompt writing and would love a real, production-scale example to study. Can I read the one behind Sonnet 5.6 in the Claude apps?**

You can, because it's published. A system prompt is the set of standing instructions that a model receives ahead of the conversation, and the one that Claude Sonnet 5.6 uses on claude.ai and in the Claude apps appears in Claude Platform's release notes: https://platform.claude.com/docs/en/release-notes/system-prompts/claude-sonnet-5-6. Keep its scope in mind while you read, since the text is the prompt for claude.ai and the Claude apps. The URL ends in the model's ID, `claude-sonnet-5-6`, which confirms that you have the page for this version.